**After the SDK is installed: subscribing to Anthropic models**

Installing an SDK and configuring AWS credentials leaves one more setup task for using Claude through Amazon Bedrock, which is subscribing to the models. Two things matter here. Availability of Anthropic models varies by region, so consult the AWS documentation on model availability by region for current details. Access also has to be requested, and the place to do it is AWS Console > Bedrock > Model Access.